An organization with zero data retention for Claude Code can open shared boards in chat and Cowork but not in Claude Code, and zero data retention does not cover those boards. An organization with a HIPAA-ready configuration has no access to the boards at all. Both restrictions are launch limitations on data controls for Claude Whiteboards, the beta shared board for thinking through ideas with Claude.